Does running an agent's tools on your own infrastructure mean adopting one particular sandbox vendor? For Claude Managed Agents, it does not. Anthropic keeps running the agent while a process you control, called the environment worker, executes each tool call that Claude requests. You can build this worker on whichever sandboxing platform your team already operates or prefers. The feature that allows this arrangement is self-hosted sandboxes, which is in beta and requires the `managed-agents-2026-04-01` beta header.